Claude Opus 5 supports all five effort levels, with `high` as the default and the place to begin. Move up to `xhigh` for demanding coding and agentic work, or to `max` when a task justifies unconstrained token spending. Use `low` and `medium` liberally as the primary control for token cost and response time wherever evals show quality holds. If the effort settings came from an earlier model, run a fresh effort sweep on your evals instead of reusing them.